**We're a platform applying the EFS Terraform on a customer's behalf. Is the profile ID only needed when the customer runs it?**

It's needed whoever runs it. When an Enterprise Frontier Safeguards (EFS) bucket is for one customer of a company that offers Claude to its own customers, add that customer's user profile ID to every apply, unless the value is written into your copy of the file:

```bash
-var "user_profile_id=uprof_..."
```

With the value, the bucket's IAM roles accept only the calls that Anthropic makes for that customer. Without it, they accept calls for your whole organization, which can include your other customers. A later apply that has neither the flag nor a written-in value stops before it changes anything.